**`ClaudeOrchestratorDisconnected` next to `ClaudeOrchestratorSessionsWaiting`**

`ClaudeOrchestratorDisconnected` is a sample Prometheus alert for the orchestrator in Claude Code self-hosted environments (public beta on Team and Enterprise plans). It reports an orchestrator that cannot reach the Anthropic control plane. With on-demand runners, keep it loaded even after adding `ClaudeOrchestratorSessionsWaiting`, because that waiting-sessions alert stops firing about 2 minutes after the last orchestrator in the namespace disconnects.

```yaml
- alert: ClaudeOrchestratorDisconnected
  expr: claude_code_self_hosted_orchestrator_connected == 0
  for: 2m
  labels: {severity: critical}
```